**Code review: a baseline tool-use loop for the Claude API in Python**

This loop, written for the `anthropic` Python package (2.2.0 or later), is an excerpt of the unoptimized agent in the Claude Cookbook's latency guide. `cfg` sets the model, effort and thinking. `desk_agent` is the example's own module of simulated insurance tools, and a "terminal" tool is one that records the answer.

```python
while True:
    m = client.messages.create(
        **cfg.kwargs(), max_tokens=MAX_TOKENS, system=prompt, tools=tools, messages=history
    )
    history.append({"role": "assistant", "content": m.content})
    uses = [b for b in m.content if b.type == "tool_use"]
    if m.stop_reason in ("max_tokens", "refusal"):
        break
    recorder = next((b for b in uses if desk_agent.is_terminal(b.name)), None)
    if recorder or (nudged and not uses):
        break
    if not uses:
        nudged = True
        reminder = {"type": "text", "text": desk_agent.NUDGE_MESSAGE}
        history.append({"role": "user", "content": [reminder]})
        continue
    results = [desk_agent.call_tool(task, b.name, b.input) for b in uses]
    blocks = [
        {"type": "tool_result", "tool_use_id": b.id, "content": r}
        | ({"is_error": True} if r.startswith("ERROR: ") else {})
        for b, r in zip(uses, results, strict=True)
    ]
    history.append({"role": "user", "content": blocks})
```

**Assistant turn.** All of `m.content` goes into the history, including thinking blocks. The filter on `tool_use` only selects what to run.

**Early exits.** A `stop_reason` of `"max_tokens"` or `"refusal"` ends the task, which is graded as wrong.

**Replies without a tool call.** The model gets a single reminder. After `nudged` is set, another reply with no tool call ends the task with nothing recorded.

**Several tools in one reply.** The lookups run one after another, and their results travel back together in one user message, ordered as the calls were. Each block carries the `tool_use_id` of its call, and a failed lookup gains `"is_error": True`.

**Call count.** Nothing caps the number of calls here. Apart from the exits above, the loop repeats until an answer is recorded.